**Claude mentioned a changelog link in its own reply, I said "open that one", and web fetch refused. Why?**

The link existed only in text Claude wrote, and the Claude API's web fetch tool doesn't treat Claude's own output as a valid origin for a URL. The system prompt has the same status: an address that appears there and nowhere else can't be fetched either.

The fix in both cases is to have the URL arrive in a user message. For a link you keep in the system prompt, repeat it in the user turn:

```json
{
  "role": "user",
  "content": "Summarize https://example.com/article"
}
```

URLs found in client-side tool results or in earlier web search or web fetch results are also fetchable by default.